A rule that matched one exact Claude Tag token subject may stop accepting a Slack channel's identity tokens right after the channel is shared with, or unshared from, another workspace in an Enterprise Grid. The likely cause is that the agent ID at the end of the `sub` claim changed, which either event can trigger. Federated agent access rules survive this change when they match only `wimse://identity.anthropic.com/org/<your organization ID>/agent/`, the organization's **Subject prefix**.